The Crustdata plugin, according to its listing in the Claude marketplace, offers two kinds of search: people search and company search. The listing puts the coverage at 1B+ profiles and 60M+ companies. Alongside search, it names job postings, contact enrichment and job-change data, and it says that a user reaches all of these by asking Claude.